Several services in a retailer's Microsoft Entra tenant can request tokens for the shared Claude API audience, but only the product-review summarizer on AKS should be allowed in through its setup. The developer needs to single out that workload, and is unsure which GUID belongs where.

A federation rule in Anthropic's Workload Identity Federation does this by matching claims in the Entra-issued token. For Entra Workload Identity on AKS, the rule matches `oid`, the managed identity's object ID, and `tid`, the tenant ID. With v2.0 tokens, `audience` holds the client ID of the app registration that represents the Claude API audience, the `<APP_ID>` GUID:

```json
"match": {
  "audience": "<APP_ID>",
  "claims": {
    "oid": "9f8e7d6c-1a2b-3c4d-5e6f-...",
    "tid": "<TENANT_ID>"
  }
}
```

The developer decodes a sample Entra token and copies its `aud` value into `audience` unchanged, since the two must be equal.